**`auto` compared with `always_ask`**

`auto` is a `permission_policy` value in Claude Managed Agents (beta) that lets the server evaluate each tool call. When the server evaluates a call as safe, the call runs and never reaches your client. That makes `auto` an incomplete stand-in for Claude Agent SDK hooks on built-in tools. To review every built-in tool call, set `permission_policy: always_ask`, and answer the calls that pause for approval with `user.tool_confirmation` events.